**One policy for the toolset, separate switches for the web tools**

An agent that works without internet research should have both web tools off, while a research agent that depends on the web has both on. Those per-tool switches go in `configs`, and the toolset's default permission policy goes in `default_config`. Both belong to the `agent_toolset_20260401` entry that Anthropic's `ant` CLI accepts on the beta command `beta:agents create`. The web-off version:

```sh
--tool '{type: agent_toolset_20260401, default_config: {permission_policy: {type: auto}}, configs: [{name: web_fetch, enabled: false}, {name: web_search, enabled: false}]}'
```